Picking apart a response body to learn why a Claude API call failed became unnecessary for developers who updated to the latest SDK version. From November 4, 2026, the code, message, and details that the API returned were available on every API error that the SDK raised, so a handler could target a single cause. Anthropic released this addition to the SDK under the name error codes.